**`subscribeWithView`**

`subscribeWithView` is the `IZoomVideoSDKCanvas` method that makes the Zoom Video SDK on Windows render a remote user's video directly into a window handle (HWND). In the Zoom plugin's Win32 example, the app gets the session with `getSessionInfo()`, walks `getRemoteUsers()` with `GetCount()` and `GetItem(i)`, takes each user's canvas from `GetVideoCanvas()`, and subscribes with original aspect and automatic resolution:

```cpp
IZoomVideoSDKSession* session = m_pZoomSDK->getSessionInfo();
IVideoSDKVector<IZoomVideoSDKUser*>* userList = session->getRemoteUsers();

for (int i = 0; i < userList->GetCount(); i++) {
    IZoomVideoSDKUser* user = userList->GetItem(i);
    IZoomVideoSDKCanvas* canvas = user->GetVideoCanvas();
    canvas->subscribeWithView(hwnd, ZoomVideoSDKVideoAspect_Original, ZoomVideoSDKResolution_Auto);
}
```

Here `m_pZoomSDK` is the app's `IZoomVideoSDK*`.